A team lead at a utility company runs one Claude API agent behind both a web chat and a call line, and wants a single fastest setup to copy into both. No universally fastest configuration exists, according to the Claude Cookbook on latency optimization (November 2, 2026).

Its two products started from the same agent and both ended on Opus 5.5 at low effort with fast mode, yet with different agent loops. The chat agent, judged on the whole task (p50 time to last token), added prefetch of the first lookup and bigger pages of results, reaching 2.3 seconds. The phone line, judged on p90 time to first token, used neither and reached 0.65 seconds.

She should choose the wait that each channel's users feel and tune each loop against that measure. The figures come from a synthetic workload.